A real-estate photographer needs one short video for a listing. He is happy to leave the terminal open, provided the file simply appears when it is ready.

In the QuickDesign CLI he can block in the foreground: passing `--wait -o ./out.mp4` makes the CLI poll the job and download the result in one step.

```bash
quickdesign video generate --provider seedance \
  --image https://cdn/foo.jpg --prompt "..." --wait -o ./out.mp4
```

The wait has a cap, set with `--timeout <ms>` in milliseconds. In this foreground mode the default is 15 minutes for video and 30 minutes for upscale jobs and batches. QuickDesign's README says video generations commonly take 5–15 minutes, so a slow job can approach the video default, and a larger `--timeout` allows more time.